Structure and framing that are usually 80 to 90% usable is the result HubSpot's Maggie Flinn reported for executive decks drafted from raw analysis and a specific request. The draft arrives as a narrative arc with speaker notes, and what remains is work that depends on her context, for example checking the asks against real resourcing constraints. Further rounds sharpen it, using prompts like "reframe this as an ask instead of a status update" and "flag where I'm under-resourced." Flinn, a Lead Program Manager, does this drafting and iteration in Claude Cowork.